To give Claude model-specific guidance without editing every CLAUDE.md file, have Claude Code inject text whenever the session's model changes. The text rides along with the first request sent after the switch, provided the hook finishes in time. It can come from plain stdout on exit code 0, for example from an `echo` command, or from a string in the `additionalContext` field of JSON output. The hook event that does this is `PostModelSwitch`, which requires Claude Code v2.1.251 or later and can't block the switch, since the model has already changed.